# What an MCP App Widget Hears During a Tool Call: A Timeline

An MCP app widget runs in an iframe mounted by the chat host and receives events through handlers on its `App` object from `@modelcontextprotocol/ext-apps`. The `build-mcp-app` skill in Anthropic's `mcp-server-dev` plugin documents these handlers; here they are arranged by when they matter.

**Before connecting.** The widget assigns `app.ontoolresult` ahead of `await app.connect()`. The tool result may arrive immediately after connection, so the handler must already be in place.

**After connecting.** `app.getHostContext()`, which reads the host context, is called only once `connect()` has run.

**While arguments stream.** `app.ontoolinputpartial = ({ arguments }) => {...}` fires as Claude is still streaming the tool's arguments. The widget can draw a skeleton, a placeholder such as "Preparing: <title>…", before any result lands.

**When the arguments are delivered.** `app.ontoolinput = ({ arguments }) => {...}` carries the arguments that Claude passed to the tool. A widget that needs to know what was asked for, for instance to highlight the search term, reads them here.

**If the call is aborted.** `app.ontoolcancelled = () => {...}` fires, and the skeleton should be cleared.

**When the result arrives.** The tool handler's return value is piped to the widget and `ontoolresult`, the primary data-in path, fires:

```js
app.ontoolresult = ({ content }) => {
  const data = JSON.parse(content[0].text);
  renderUI(data);
};
```

**As the user changes the host.** `app.onhostcontextchanged = (ctx) => {...}` delivers live updates, such as the user switching on dark mode or expanding to fullscreen.